Before building a full event sync for a cinema chain, a developer wants a smoke test: one tiny request showing that the key works and what a response looks like.

Asking the Compliance API's Activity Feed for a single record does that. With `limit=1`, this cURL call returns the organization's most recent activity event, provided the key has the `read:compliance_activities` scope:

```bash
curl --fail-with-body -sS \
  "https://api.anthropic.com/v1/compliance/activities?limit=1" \
  -H "x-api-key: $ANTHROPIC_COMPLIANCE_ACCESS_KEY" \
  -H "anthropic-version: 2026-10-21"
```

The key goes in `x-api-key`, and the version header is `anthropic-version: 2026-10-21`. A successful reply is a JSON object with four members the test can check for: `data`, an array of `Activity` records, along with `has_more`, `first_id`, and `last_id`. The newest event sits inside `data`.